The Compliance API lets Claude Enterprise admins retrieve the conversation content of local Cowork sessions, the sessions in which Claude's work runs on the user's computer and history is stored there. Deletion endpoints for local sessions aren't available yet, so the API doesn't offer a way to remove that content. This applies to Enterprise organizations where Chat and Cowork are separate options.